**Design note: threading and shutdown for an async Claude service in Java**

*Context.* The service runs on Java 21 and uses the Anthropic Java SDK. Its callbacks write each result to a database, so they block.

*Client type.* All calls are asynchronous, so the service uses `AnthropicClientAsync`, built through `AnthropicOkHttpClientAsync`. It takes the same options as the synchronous client, while most methods return futures; `client.messages().create(params)` yields a `CompletableFuture<Message>`.

*Executor.* The completion executor is the client's executor for starting async requests, processing responses and running callbacks chained with methods like `thenApply`. For blocking callbacks, the service passes its own through `completionExecutor`, which requires the latest SDK version:

```java
AnthropicClientAsync client = AnthropicOkHttpClientAsync.builder()
    .fromEnv()
    .completionExecutor(Executors.newVirtualThreadPerTaskExecutor())
    .build();
```

Java 21 is the minimum for virtual threads. A deployment on an earlier release would use `Executors.newCachedThreadPool()` in the same position.

*Ownership.* Closing the client shuts down a supplied `ExecutorService`. The service therefore treats this executor as belonging to the client, and neither other clients nor other application code submit tasks to it.

*Cancellation.* When a result is no longer wanted, the service cancels the call's future. From Java 9 onward this also aborts the underlying HTTP request and ends any retries, so the behavior applies on this runtime.

*Shutdown order.* A call still in flight when the client closes can fail with `RejectedExecutionException`. The sequence is therefore:

1. Stop issuing new calls.
2. Wait for the outstanding futures to finish.
3. Close the client.